To keep an MCP tunnel's connect token away from a TLS-intercepting forward proxy in Claude Enterprise, limit inspection to the setup component. Its requests and its setup token remain visible to the proxy. You have to exempt two hostnames, and you accept that connections under the exemption have no Tenant Restrictions header and fall outside Tenant Restrictions. This choice is called exempting the tunnel client.